A `workspace:developer` rule in Workload Identity Federation stays a workspace-level rule even when its target service account has `organization_role=admin`. Tokens minted under it get Claude API access in the rule's workspace only and no Admin API access, since the rule's `oauth_scope` caps the token below the account's role. Full Admin API access on Claude Platform, apart from a few requests, comes from a different pairing: an `org:admin` rule targeting an `admin` service account.